Knowing what is working in a post-acquisition plan requires tracking profit and loss impact initiative by initiative, since top-line EBITDA alone is not enough. The plan should also be developed together with management instead of imposed on it, because their buy-in is critical, and its assumptions should always be pressure-tested with operating partners or industry experts. These three positions are held by value-creation-plan, a private equity skill for Claude in Anthropic's anthropics/financial-services repository.